**How do I stop my Claude subscription on Android?**

*I've been poking around the Claude app on my Android phone, where I signed up for Ultra, and I can't see how to stop it renewing. What am I missing?*

The option is under Billing, and the final steps happen in Google Play. To cancel a Pro, Max, or Ultra subscription on Claude for Android:

1. Open the side menu.
2. Tap the gear (or your initials or photo) at the bottom.
3. Tap "Billing."
4. Tap "Manage subscriptions."
5. Follow the prompts in Google Play to cancel.

Cancel at least 24 hours before your next billing date so that you aren't charged for the next billing period.